Kenji's agent needs half a minute per question, so he has blocked out a week to optimize the function behind its tool. He has not measured whether that function is the slow part.

The Claude Cookbook "Tool evaluation" notebook (September 10, 2025; Python, Anthropic SDK, agent loop set to `claude-sonnet-4-6`) lets him check first. Its report gives a Duration for the whole task and, under Tool Calls, a `durations` list that times each individual call. In the sample report, each calculator call recorded roughly 0.0001 (for example `8.7738037109375e-05`), while the sphere, standard deviation and pH tasks took about 20 to 38 seconds each. Running the tool was a negligible part of the task time.

Kenji can evaluate his own tool the same way, add up its `durations`, and compare the sum with the task's Duration before rewriting any code.